Fortune-cookie messages need very little deliberation, says the developer of a novelty bakery's slogan generator. He wants Claude to skip its private working-out entirely and asks for the off switch.

That working-out is thinking, and on the Claude Messages API an off switch exists only in limited form. The value `thinking: {"type": "disabled"}` turns thinking off on models that accept it, and just a few models do. Code that depends on it won't carry over to every model.

Lowering effort is the better first step. Effort sets how readily and how deeply Claude thinks, and reducing it is the intended fix for routine requests that cost too much or take too long. The bakery's developer tries a lower effort first, and considers disabling thinking only if that falls short and his model allows it.